**Anything that rules out batching my eval suite?**

*Our evaluation runs against Claude go unattended and already use prompt caching. Before I port them to the Batch API, what won't carry over?*

Three things don't combine with the Batch API: fast mode, message threads, and Claude Managed Agents sessions. If the suite depends on none of them, it is a good fit, because batching works alongside most other cost levers.

Evaluation runs, like backfills and scheduled jobs, are unattended agent work, and for that kind of work batching is the second-largest free lever after prompt caching ("free" meaning it cuts spend without touching quality). The discount is 50% on every token, cached ones included, with results arriving within 24 hours.